Yuki labels the agent in her example notebook by copying the filename, underscores and all. The code raises no complaint about the label, so she assumes that runs of her notebook are being credited to it.

That assumption is unsafe in the Claude Cookbooks (anthropics/claude-cookbooks). Its CONTRIBUTING.md has contributors tag Managed Agents with an `anthropic_cookbook` metadata value, and the value has a fixed shape. It is `claude-cookbooks/` plus the notebook filename in kebab-case, meaning lowercase words joined by hyphens. The file `data_analyst_agent.ipynb` becomes `data-analyst-agent`:

```python
metadata={"anthropic_cookbook": "claude-cookbooks/data-analyst-agent"}
```

The guide says to use lowercase letters, digits and hyphens only. It warns that a value in any other shape is ignored for attribution, "with no error to warn you." Yuki has to check the value herself, swapping her underscores for hyphens and dropping the `.ipynb` ending.